To keep reasoning from sprawling, the developer of a greenhouse irrigation planner on Claude Haiku 4.5 has been writing "don't overthink this" into every prompt. What she actually wants is a set allowance for reasoning, expressed as a number.

The Claude API provides that through extended thinking, where `budget_tokens` gives Claude a fixed thinking budget. In the Python SDK:

```python
client = anthropic.Anthropic()

response = client.messages.create(
    model="claude-haiku-4-5-20251001",
    max_tokens=16000,
    thinking={"type": "enabled", "budget_tokens": 10000},
    messages=[{"role": "user", "content": prompt}],
)
```

Extended thinking is a deprecated setting for earlier models, intended for cases where adaptive thinking isn't available. Claude Haiku 4.5 is such a case, because extended thinking is all it has. On a model with adaptive thinking, Claude thinks when the request calls for it, and `output_config.effort` sets the depth instead. Claude 4.7 and later models return a 400 error for `"enabled"`.